A project coordinator at an architecture firm keeps her team's drawings and contracts in Kiteworks and spends part of each morning clicking through folders to find and tidy documents. She wants to ask an AI assistant to do that work, but the assistant has no link to her Kiteworks instance.

The Kiteworks MCP Server is the plugin made for this connection. It is listed in the Claude marketplace at claude.com/marketplace/plugins/kiteworks-mcp-server, where it is described as securely connecting AI assistants to a user's Kiteworks instance for three kinds of work: file operations, folder operations and search. Those three areas match the finding and tidying she does by hand. The listing page carries an "Add to Claude" link, which opens in a new tab.